Rafael, a contractor setting up the desktop app for a museum, has a vendor's word that the proxy passes output along live. He would like a quick test he can run himself without installing anything on staff laptops.

A terminal is enough. An LLM gateway for Claude Desktop on 3P (third-party) must stream responses without buffering, and the check is to run a streaming `POST /v1/messages` request with `curl -N`. Rafael points it at the hostname clients use, so the request travels the route that staff sessions will take. Then he watches the output. Events should print as they are generated. If they all appear in one burst at the end, something on the route is buffering, and he should fix that before rollout, because buffering affects compaction of long conversations and Auto mode verdicts.